**Sync from GitHub (Claude Tag plugin marketplace)**

**Sync from GitHub** is the option that registers a Claude Tag skills repository as a plugin marketplace. To reach it, open **Organization settings > Plugins & skills**, click **Add**, and choose it from there. Organizations whose settings list **Policy** as its own page open **Plugins** instead and click **Add plugins** to find the same option. Next, select the repository, make sure **Sync automatically** is on, and click **Create**. A github.com repository requires the GitHub connector to be enabled for the organization.